A living artifact, in the Claude Code team's comparison of artifact types, supports ongoing work such as a project or a product launch. Someone comes back to it on an ongoing basis, even if only you. Its data is live through Claude Data or refreshed by a routine (a task Claude runs on a schedule), with the last refresh time shown. A named owner or a routine handles upkeep, and it ends when the initiative it supports ends. Examples are a program or project tracker, a standing dashboard and a reference page.